A backend developer at a media company reaches Claude through Google Cloud. She knows her project and her workspace ID and wants to see what is mounted in an agent session, but she cannot work out where those two values belong in the request.

On Google Cloud (Anthropic managed), both go into the URL path of List Session Resources, the beta Managed Agents endpoint. The host is `claude.googleapis.com`, the location segment is `global`, and the usual `/v1/sessions/$SESSION_ID/resources` path follows `/invoke`:

```bash
curl https://claude.googleapis.com/v1/projects/$ANTHROPIC_GOOGLE_CLOUD_PROJECT/locations/global/workspaces/$ANTHROPIC_GOOGLE_CLOUD_WORKSPACE_ID/invoke/v1/sessions/$SESSION_ID/resources \
    -H 'anthropic-version: 2026-10-21' \
    -H 'anthropic-beta: managed-agents-2026-04-01' \
    -H "Authorization: Bearer $(gcloud auth application-default print-access-token)"
```

She sets `ANTHROPIC_GOOGLE_CLOUD_PROJECT`, `ANTHROPIC_GOOGLE_CLOUD_WORKSPACE_ID` and `SESSION_ID` before running it. This example sends no `anthropic-workspace-id` header; the workspace ID appears after `/workspaces/` in the path.